**The Personal connectors admin tab in Claude Tag**

The **Personal connectors** tab is where an admin on a Team or Enterprise plan manages Claude Tag personal connectors for the whole organization. Personal connectors are tools members add to their own claude.ai accounts, which Claude can use for their requests in Slack channels. The tab sits under **Claude's access** at `claude.ai/admin-settings/claude-tag`. Settings made there apply to every workspace and channel.